`subagents` and `workflows` are parts of the `multiagent` setting, which goes on an agent in Claude Managed Agents (beta) and coordinates several agents, subagents or threads. Its shape, with the subagent details left out, is:

```
multiagent: {type: "multiagent_20261001", subagents: {...}, workflows: {type: "enabled"}}
```

The setting is paired with a line in the system prompt for runs. Multiagent setups make use of session threads and cross-posted tool confirmations.